**Google Cloud KMS: label, sharing policy and key version**

Google Cloud KMS keys used as Anthropic customer-managed encryption keys (CMEK) can fail verification for these reasons:

| Cause | Fix |
| --- | --- |
| The organization label is wrong. | Give the key the organization label with your Anthropic organization ID in lowercase. |
| The domain restricted sharing organization policy blocks the grant to Anthropic's service account. | Add an exception. |
| The key version is disabled or destroyed. | Make sure the key's primary version is enabled. |